Organizations that want web search in Claude Desktop to run through Brave, Tavily, Exa or a provider of their own can add it as a managed MCP (Model Context Protocol) server. The `provider` field takes `brave`, `tavily`, `exa` or `custom`, and `headers` maps header names to strings. Only the `custom` provider uses `customUrl`, so this Tavily entry omits it:

```json
{
  "mcp": {
    "managedServers": [
      {
        "name": "Web search",
        "server": "websearch",
        "provider": "tavily",
        "headers": { "<header-name>": "<string>" }
      }
    ]
  }
}
```

What marks the entry as web search is `"server": "websearch"`. Claude Desktop v1.15962.0 added that value to the MDM enum `managedMcpServers[].server` on 2026-06-25.